Returning without an exception is not enough for a review to count as finished. The Claude Cookbook's scheduled repository reviewer, a Python recipe on the Claude Agent SDK, also requires a `success` subtype, a session id and a non-empty structured payload, since the next cycle must resume the first run's session. If the first run misses any of these, despite no `ResultError` appearing, the code raises `RuntimeError("run 1 did not complete; there is no session to resume")` after logging a `REVIEW-CYCLE-INCOMPLETE` line. Here `first` holds that run's outcome.

```python
if first.subtype != "success" or first.session_id is None or not first.payload:
    print(f"REVIEW-CYCLE-INCOMPLETE stage=run-1 subtype={first.subtype}")
```